Can a strong supervisor make up for the least expensive workers? A volunteer maintaining a food-bank scheduling tool hopes so, and plans Claude Haiku 5.5 subagents under an orchestrator on Claude Managed Agents.

Anthropic's internal defect-search benchmark says partly. With Claude Opus 5.5, Claude Fable 5.1, or Claude Fable 5.2 orchestrating Haiku 5.5 subagents, mean F1 landed between 0.677 and 0.716 at $47 to $88 USD per run. All three beat Claude Haiku 5.5 alone (0.577, $25 USD), and all three trailed Claude Sonnet 5.5 alone (0.760, $103 USD).

If the budget stretches that far, Sonnet 5.5 with no orchestrator is the higher-scoring option on average. Its results swung widely, though, from 0.669 to 0.788 across runs, for a cause that is not known, so the volunteer should judge it on several runs.